On his first day with an inherited warehouse application, a contractor named Diego asks where its modernization stands. Nobody has started: there is no analysis and no new code.

When nothing exists yet for a system, the `modernize-status` command of the Code Modernization plugin for Claude Code gives one answer, which is to run:

```
/code-modernization:modernize $system --source <path to the code>
```

Here `$system` is the name of the system being modernized, and `--source` points at the legacy code. That command asks what the person wants to do and then starts preflight, the first stage in the plugin's order. Diego fills in the warehouse system's name and the folder that holds its code, answers the questions, and the work begins from there.